# How to clear out a finished project in Claude Code

These steps use features that arrived in Claude Code 2.1.121, 2.1.122 and 2.1.126. Confirm your version first with `claude --version`.

**1. Look up any session that you still need.** Purging deletes transcripts, so review them beforehand. If you remember a session only by the pull request it produced, open `/resume` and paste the PR URL into the search box. Version 2.1.122 (April 28, 2026) made that search find the session that created the PR, for GitHub, GitHub Enterprise, GitLab and Bitbucket.

**2. Delete the project's Claude Code state.** Version 2.1.126 (May 1, 2026) added `claude project purge [path]`. The command removes all state that Claude Code holds for a project: transcripts, tasks, file history and the config entry. The path is an optional argument. Begin with a dry run, then repeat the command without that flag:

```bash
claude project purge ./old-service --dry-run
claude project purge ./old-service
```

Besides `--dry-run`, the command supports `-y/--yes`, `-i/--interactive` and `--all`.

**3. Remove leftover plugin dependencies.** Some plugin dependencies are installed automatically and can end up orphaned. Version 2.1.121 (April 28, 2026) added a command to remove them:

```bash
claude plugin prune
```

When you are uninstalling a plugin anyway, `plugin uninstall --prune` cascades the removal to those orphaned dependencies.

The two deletion commands have different targets. `claude project purge` acts on a project's state, while `claude plugin prune` acts on orphaned auto-installed plugin dependencies.